**Q: I'm defining types for my browser executor. Is result `content` a string or an array?**

Allow both. A `tool_result` for Claude's browser use tool (`browser_toolset_20260801`) accepts a plain string or a list of content blocks. The list form matters for navigation and tab-management members, because a real executor adds a `browser_state` block, which reports tab state, to those results. A `navigate` result's content might be:

```json
[
  { "type": "text", "text": "Navigated to https://example.com/docs" },
  {
    "type": "browser_state",
    "tabs": [
      {
        "tab_id": "tab-1",
        "title": "Documentation",
        "url": "https://example.com/docs",
        "active": true
      }
    ]
  }
]
```

A stub that hands back only a string for `navigate` is a placeholder, and it should gain that block in a working implementation.